Imagine an application that sends the summary on the first request after compacting, then rebuilds `messages` from only the newer turns. The call can succeed, yet Claude receives no summary of the early conversation. Where the model has preserved thinking, all thinking since the swap is invalidated, and thinking from before it is invalidated as well except when the whole history is sent again. The missing piece is the `compaction` block from on-demand compaction, the Claude API beta with header `compact-2026-09-04`, which every later request needs.